**Q: If I stop giving everybody `admin` through `default_role`, what will my users notice? And do I really have to, for self-hosted Claude Managed Agents 0.20.0?**

You have to. Coming from 0.17.0 or earlier, 0.20.0 doesn't start if everyone gets `admin`, whether through `default_role` or through a group pattern such as `*`. Grant `admin` only to named groups. The visible effect is that callers with a lower role see only what they created, so decide who needs the wider view and put those people in a named admin group.

While you're in those settings, check the server API key. The sample value `<pick-a-strong-server-api-key>` is publicly known, and 0.20.0 doesn't start with it either. Replace it with a key of your own.